**Finding the slow spots in an app built on the Claude API**

Customers of a small travel startup complain that its itinerary assistant takes too long to answer. Jun, who wrote the code that calls the Claude API, has been sprinkling timers through it and changing settings by guesswork, then rerunning his test prompts by hand to see whether quality dropped.

Claude Code has a command for this job. Version 2.1.319 (November 6, 2026) added it, and Jun types it in a Claude Code session:

```
/claude-api latency-optimize
```

The command does two things. It finds where the Claude API code makes people wait, and it tries faster settings against the developer's eval, meaning the set of tests used to judge the app's output. Jun's test prompts are the natural starting material for that eval, which is what the faster settings get tried against.